# Glossary: configuration names in Claude Code 2.1.334

Each entry is a key, flag, marker or file name whose handling was added or changed in Claude Code 2.1.334.

**`cacheWrite5m`, `cacheWrite1h`**: Keys added to `modelPricing`. The old keys still work alongside them.

**`longPrompt`**: A `modelPricing` key added for Haiku 5.5.

**`cache_write_5m`, `cache_write_1h`, `long_prompt`**: The snake_case keys added to the gateway's `pricing.overrides`. Here too the old keys continue to work.

**`__SYSTEM_PROMPT_DYNAMIC_BOUNDARY__`**: A line that can appear in the text given to `--system-prompt`. On Bedrock, Agent Platform, Foundry and gateways, or with experimental betas off, the text above this line gets a cache breakpoint of its own.

**`--health-host 127.0.0.1`**: An option added to the orchestrator of the self-hosted runner. It is for the orchestrator's health and metrics pages.

**REVIEW.md**: A file that `/code-review` follows. The release added folder-level support, so local reviews also follow REVIEW.md files in folders above a committed change.

These names belong to different places and are not interchangeable. The camelCase pricing keys go in `modelPricing`, while the snake_case ones go in the gateway's `pricing.overrides`. The boundary marker is a line of system prompt text, `--health-host` is passed to the runner's orchestrator, and REVIEW.md is a file placed in a folder.